**Our base image ships an older git. What's the minimum version for a Claude Code self-hosted runner host?**

The minimum depends on which runner features you use:

| Feature | Minimum Git |
| :- | :- |
| SSH commit signing with `--configure-git` | 2.34 |
| `--use-anthropic-git-proxy` | 2.32 |
| Resuming sessions from branches pushed by `--push-outcome-on-release` | 2.29 |

If you leave out all three and manage git identity yourself, Git 2.24 is enough. With `--configure-git`, the runner checks the version at startup and exits with an error when git is older than 2.34. Runners behind a self-hosted Agent Proxy have a git version requirement of their own, given in the runner requirements for the Agent Proxy. Self-hosted environments are in public beta on Team and Enterprise plans.